**Send-to-user tool: declaration and system prompt**

A send-to-user tool is a tool that Claude calls to deliver a message to the user. It matters with async tools on the Claude API, where Claude can report on one call and then `wait` for another, making the report text before a tool call that may not arrive as text. The application lists the tool in `tools` on the first request. Its system prompt tells Claude to use the tool for such reports and to reply in ordinary text when no call is running. Delivery becomes more likely but not certain, as Claude can still write text and then call `wait`.